At a fashion marketplace, every team sends model traffic through one shared internal proxy, which issues each team a token and expects an extra header. A developer building on the Agent SDK runtime of Anthropic's commerce-agents repository needs her agent to follow that route.

The in-house gateway target requires `ANTHROPIC_BASE_URL`, set to the gateway's address. Authentication uses `ANTHROPIC_AUTH_TOKEN` or `ANTHROPIC_API_KEY`. Model ids stay first-party ids, with no platform prefix. `ANTHROPIC_CUSTOM_HEADERS` is an optional variable for this target, and since it belongs to Claude Code, that product's documentation is the reference for it. The variables go into `options.env` before the client opens, because the Claude Code CLI started by the SDK selects its destination from the environment.

```python
options, toolset = make_options()
options.env.update({
    "ANTHROPIC_BASE_URL": "https://llm-gateway.internal.example",
    "ANTHROPIC_AUTH_TOKEN": "your-token",
})
```